**What each view of the eval report is built from**

The claude-api skill includes a report builder that turns eval output into a browsable report. It reads one directory per variant, meaning one version of the Claude app being measured. Every view in the report traces back to a particular file, so the files are easiest to learn by the views that they feed.

*Scores.* Per-case scores, performance numbers and tags come from `results.jsonl`. A variant without this file has no data in the report.

*Transcripts.* Clicking through from a case opens `traces/<id>_rep<k>.json`. If the traces are absent, there is nothing to click, and nobody can audit how the app behaved on that case.

*Inline artifacts.* Images, screenshots and generated files live in sidecar files, which are referenced through the structured `attachments` slot. An input artifact is attached on the `results.jsonl` row, and an output artifact is attached on the trace turn.

*Harness Changes panel.* Two files fill it. The rationale comes from `change.md`, which says what changed and why, and the diff view comes from `change.patch`. When `change.md` is missing, readers watch a metric move with no account of the cause.

*Cumulative diff against the baseline.* This view needs a snapshot pair for every edited file, placed in the variant's directory: `<name>.before.<ext>` and `<name>.<ext>`.

The files fall into three scopes:

| Scope | Files |
|---|---|
| Every variant | `results.jsonl`, `traces/<id>_rep<k>.json` |
| Non-baseline variants only | `change.md`, `change.patch`, snapshot pairs |
| Optional | `summary.json` |

A `baseline` directory therefore needs only the first row, while `v1` and later variants need the first two.